**Supported OS list for Claude Desktop on 3P? We run Mac, Windows and some Linux.**

All three platforms can run tasks (where Claude works with files and tools on the device) with every tool in Claude Desktop on third-party (3P), though Linux is in beta:

- **macOS:** macOS 14 (Sonoma) or later, on Apple silicon or Intel (x64), installed from a `.dmg` or `.pkg`.
- **Windows:** Windows 10 build 19041 (version 2004) or later, Windows 11 included, on x64 or Arm64, installed from the `.msix`.
- **Linux (beta):** Ubuntu 22.04 or later, or Debian 12 or later, on x64 or Arm64, installed from the `.deb`.

Memory, disk space and hardware virtualization requirements apply on top of these.